The `skills` array on an agent in Managed Agents is one of two ways to give that agent Agent Skills, the packages of instructions and resources that extend Claude. Skills attached in this array become available to the agent. The other route is to load skills from a GitHub repository that is mounted on the session. This usage differs from the Messages API, which uses `container.skills`.